In C#, `BetaToolError` carries your own failure content from a tool to Claude. Throw it from inside the tool body, and the Claude SDK's beta tool runner converts it to a `tool_result` with `is_error: true` containing what you supplied. This matters because the C# runner offers no hook for examining a tool result before it is sent.

```csharp
catch (HttpRequestException ex)
{
    throw new BetaToolError($"Weather service unavailable: {ex.Message}");
}
```